The Claude Code name may appear in an accurate plain-text statement that a company's product has Claude Code preinstalled or runs Claude Code. The Claude Code and Anthropic names and logos can't be part of the company's own product, feature, or company name, can't appear in its own logo, and can't be used in a way that suggests Anthropic built, endorses, or is partnered with the product. Any other use of Anthropic's names or logos falls under Anthropic's Trademark Guidelines and needs written permission.